# Decision guide: retry or give up on a remote session transcript

Remote sessions, in the Claude Compliance API, are sessions that run in the cloud. Their transcripts come from `GET /v1/compliance/apps/sessions/remote/{session_id}/messages`. When that call fails, these questions settle the next move.

**Is the status 400?** A session ID that is not a well-formed `cse_` identifier gets 400 Bad Request, never the not-found response. Correct the ID before resending. Local sessions, which run on users' machines, follow the same rule with the `clls_` form.

**Is it a 404 `not_found_error` reading `Remote session not found.`?** Three explanations are possible: the `cse_...` session does not exist or was deleted, it belongs to an organization your key cannot read, or its `status` is still `pending`. A pending session has not started and has no transcript to return. Call `GET /v1/compliance/apps/sessions/remote` to confirm both the ID and the `status`.

| What the list shows | Meaning | Action |
| --- | --- | --- |
| Session listed as `pending` | No transcript yet | Retry after it leaves `pending` |
| Session no longer listed | It has been deleted | Stop; the transcript is not retrievable |

**Does the same waiting logic apply to local sessions?** It does not. The retry branch exists because remote sessions have a provisioning state, and their 404 in that state lasts only until the session starts. Local sessions never pass through `pending`, so `Local session not found.` is not transient. A client that shares one retry routine between both session types would keep resending local requests with nothing to wait for.